The Informatica plugin for Claude checks four governance properties in the enterprise catalog: ownership, certification, sensitivity and applicable policy. It also gives safe-usage guidance, which its Claude marketplace listing describes as "grounded in catalog metadata." Both the checks and the guidance are meant to come before any data is queried. The plugin works with Informatica Intelligent Data Management Cloud.